The Data Coordinating Center (DCC), if one exists for a study, is where serious adverse event (SAE) forms are generally submitted. Section 8.3.6 of the FDA clinical protocol template in Anthropic's clinical-trial-protocol skill names two triggers for the form. One is that the principal investigator (PI) or Sub-investigator considers the adverse event serious. The other is that the event meets the definition in Section 8.3.2, Definition of Serious Adverse Events.